`BetaSummarizeCompaction`, which compacts a whole conversation into a signed `compaction` block in the Claude API's beta Messages API, uses the server's own summarization prompt unless `instructions` are given. When they are given, the `instructions` replace that prompt for the request that carries them. An `instructions` value that is empty or only whitespace counts as absent.